Sharing a field name does not mean sharing rules: in Claude Managed Agents (beta), both sessions and scheduled deployments have `initial_events`, but one event type works in just one of them. A scheduled deployment's list can include it. A session's list, sent with the request that creates the session, cannot, as it is limited to `user.message` and `user.define_outcome`. The event type accepted by the deployment and refused by the session is `system.message`.